`{ESC_WAVE}` is a placeholder in the plan brief that the `/math-proof:siege` skill (math-proof plugin) gives its judge each round. It is empty when the round number is below ESC_ROUND, and from ESC_ROUND on it holds the Escalation rule. That rule governs only while no complete written proof or refutation of the [GOAL] claim, the ledger's target statement, is in hand. Once one exists, the audit rule and the shrunken wave take over, and the Escalation rule's items (a)–(c) are ignored.